To balance its traffic, a translation service routes short jobs to `claude-haiku-4-5-20251001` and long manuals to `claude-opus-5-6`. Both hand results to a `store_translation` tool. The developer wants the translated text to start arriving sooner and has begun a hand-kept list of models presumed to allow it.

The list is unnecessary. Fine-grained tool streaming on Claude Platform, which delivers tool input without server-side buffering or JSON validation, is available on every Claude model. It is switched on per user-defined tool, on a streaming request, so one definition serves both routes:

```json
{
  "name": "store_translation",
  "description": "Save a translated document",
  "eager_input_streaming": true,
  "input_schema": {
    "type": "object",
    "properties": {"text": {"type": "string"}},
    "required": ["text"]
  }
}
```

Whichever model answers, the concatenated `partial_json` fragments might not be valid JSON, and a `max_tokens` stop can cut the parameter short. The parse needs a guard.